**Manual retry on Claude Opus 4.8 at the cache-read rate, in Python**

To retry a blocked Claude Fable 5 turn by hand, without server-side fallback, and have the cached prefix billed as a cache read, first pull the credit out of the blocked response. It is `None` when no billable prefix was cached, so check before sending it. Reuse the same `messages`, plus the same `system` and `tools` if the blocked call had them. The token travels through `extra_body` as `fallback_credit_token` under the `fallback-credit-2026-06-01` beta.

```python
from anthropic import Anthropic

client = Anthropic()

# blocked_response and messages come from the blocked claude-fable-5 call
credit = getattr(blocked_response.stop_details, "fallback_credit_token", None)
if credit is not None:
    retry = client.beta.messages.create(
        model="claude-opus-4-8",
        max_tokens=1024,
        messages=messages,
        betas=["fallback-credit-2026-06-01"],
        extra_body={"fallback_credit_token": credit},
    )
```